Nadia, a junior developer, keeps getting asked to confirm edits on a project she inherited. She has several add-ons installed and cannot tell which piece of configuration is interrupting her.

The Claude Code permission prompt itself carries the answer. When a `PreToolUse` hook, a handler that runs before a tool call, returns `permissionDecision: "ask"`, the prompt includes a label identifying where the hook came from:

* `[settings]` marks a hook from any settings file or from agent frontmatter.
* `[plugin:<name>]` marks a plugin's hook, with the plugin's name filled in.
* `[skill]` marks a hook from skill frontmatter.

If Nadia sees a plugin label, she knows which plugin is requesting confirmation. A `[settings]` label narrows things less, since it covers every settings file as well as agent frontmatter, so she would check both kinds of place.